**I'd like to decide for myself when the next page of a Claude API list gets fetched. What does the Anthropic Python SDK give me for that?**

Keep the page object that the list call returns and use its three paging methods. `.has_next_page()` tells you whether another page exists, `.next_page_info()` returns the details used to fetch it, and `.get_next_page()` fetches it.

```python
first_page = client.messages.batches.list(limit=20)

if first_page.has_next_page():
    print(first_page.next_page_info())
    next_page = first_page.get_next_page()
    print(len(next_page.data))
```

That example uses the synchronous client. With `AsyncAnthropic`, put `await` in front of both `client.messages.batches.list(limit=20)` and `first_page.get_next_page()`. The other two methods are called without `await`.